A platform engineer was testing a new gateway build that didn't yet return the model provider's decisions. She expected every shell command in the Claude tab to stall. Her test session in **Manual** mode kept running them, and she wondered whether something was broken.

The behavior matches how Claude Desktop 19.28495.1 or later works on an LLM gateway. A Claude tab session in **Manual** mode asks the model provider to review shell commands, and the provider's decision on each one is called a verdict. A command that gets no verdict usually runs. A command that the review flags doesn't run, and nobody is asked about it.

A command running in **Manual** mode is therefore no proof that the provider reviewed it. The word "usually" also matters to her tests: when a request is refused with some errors, such as `401`, the turn fails.